**Scope limits of the Managed Agents security settings**

Claude Managed Agents (beta) security settings stop short of four things:

- A key's permissions, which you limit at the service that issued the key.
- Your custom tools, which run in your application.
- Your MCP servers.
- Your self-hosted infrastructure.

Tightening the tool set or the environment's networking does not secure any item on this list.